**Test plan for a client that sends the `thread` field itself**

The client under test uses message threads, a beta feature of the Claude Messages API (header `message-threads-2026-08-12`) that holds a conversation on the server briefly. It performs three operations: *create* uploads the full conversation with `system` and `tools`, *continue* uploads new messages with the previous response `id`, and *replay* is a new create issued once the API can't continue the thread.

1. **Quick follow-up.** Create, then continue a few seconds later. Success is the likely result, but the test must also pass if a replay happens. Threads are best-effort, and one might end inside the 5 minutes that are the planning figure.
2. **Gap of ten minutes.** Accept either outcome. The 5 minutes run from the last response the API stored, yet the API might have chosen a longer time, at most 1 hour. It chooses whenever it stores a response, possibly differently each time, and no request setting controls it.
3. **Stubbed failure.** Return HTTP 404 with code `thread_not_found` to a continue request. Assert that the client sends a create request holding all earlier messages, the pending new messages, `system` and `tools`.
4. **After the replay.** Assert that the next `previous_message_id` equals the `id` of the replay response.
5. **Local history.** After every successful turn, assert that the client's own record has each message. A successful create or continue response doesn't say whether the turn was stored. That shows only on the following continue request, so the application's record is the source of truth.
6. **No clock logic.** Confirm that the client never consults an expiry timer. It attempts the continue request and lets the 404 trigger the replay.